**Q: How did Nevis wire Claude in, and how long did it take?**

Nevis, a wealth management AI platform, had Claude powering real operations within days, according to Anthropic's case study. The team takes two integration routes, depending on the product. For its meeting intelligence products it uses Pydantic AI, which made integration straightforward. For search and document analysis, which run across client data and communications, the team works directly with the Anthropic API through the Python module. The case study also reports that Nevis implemented its production systems with minimal engineering friction.